**Q: Doesn't "zero data retention eligible" mean nobody anywhere keeps a trace when Claude fetches a page?**

That reading goes too far. A request made by Claude's web fetch tool can leave data with a third party: the publisher of the fetched website. If Claude retrieves `https://example.com/article`, that site's publisher might retain request data, such as the fetched URL and request metadata, according to its own policies.

This holds even though the web fetch tool is eligible for zero data retention (ZDR). The eligibility has conditions of its own as well. Restrictions apply to Covered Models, and `web_fetch_20260209` and later versions are not eligible for Legacy ZDR or EFS ZDR by default because they use dynamic filtering, code-based filtering of fetched content.